**Q: I've written drug protocols for years but this is my first device trial. I take it the Synopsis in the NIH/FDA template wants different intervention details for a device than for a drug?**

Yes, the Description of Study Intervention field distinguishes the two cases. In the NIH/FDA clinical trial protocol template used by Anthropic's clinical-trial-protocol skill, the Synopsis (Section 1.1) entry for a drug or biologic includes the dose and the route of administration. A device entry instead describes each important component, ingredient and property, along with the principle of operation of the device. "Study intervention" is the template's umbrella term for the drug, biologic or device being studied, so the same Synopsis field serves all three types.